`"bypassPermissions"` is a Claude Agent SDK permission mode that runs tool calls without asking for approval, including calls to tools you did not list in `allowedTools` (the list of auto-approved tools). A few calls still go to your `canUseTool` approval callback. Use it only in CI, containers or other isolated environments where the agent's actions cannot affect systems you care about. On Linux and macOS, run the agent as a non-root user to avoid a startup failure. TypeScript uses `permissionMode`. In Python:

```python
options = ClaudeAgentOptions(permission_mode="bypassPermissions")
```